Ines keeps each client project's tool state in a deeply nested folder on her Mac. After pointing `MCP_STORAGE_DIR` at one of those folders, she finds that the MCP Inspector's mcpdo tool (v2) refuses to proceed and tells her to shorten a variable.

The cause is the socket path. mcpdo's background daemon, `mcpdod`, puts its Unix socket in a daemon directory chosen in this order: `MCP_INSPECTOR_DAEMON_DIR`, then `MCP_STORAGE_DIR`, then `~/.mcp-inspector`. A socket path longer than the platform's limit, about 104 bytes on macOS and 108 on Linux, is refused up front, and the error names the variable to shorten.

Because `MCP_INSPECTOR_DAEMON_DIR` comes first, Ines can leave her storage setting alone and give the daemon a short directory of its own:

```bash
export MCP_INSPECTOR_DAEMON_DIR="$HOME/.mcpd"
```